**Q: In `k12-lesson-differentiation` Word output, blank table cells get a sensible height without any setting from me, yes?**

A: Yes. On the Word path, where the documents are rendered from `differentiation.json`, empty table cells count as writing space and receive a grade-banded minimum height automatically, meaning the minimum depends on the grade. The `table` block has an optional `empty_row_height_pt` field. If you use it, the skill says not to set it below about 70pt for prose rows, the rows where students write prose answers. A table for written answers with an explicit height could look like this:

```json
{"type": "table", "headers": ["Claim", "Evidence"], "rows": [["", ""]], "empty_row_height_pt": 80}
```